Replacing the previous assistant content with the newest response is a mistake when a Claude API server tool turn pauses more than once. After two pauses, the second response has only what was generated since the first, so sending it alone discards the earlier work and can produce a 400 error. The correct approach is to accumulate: each response that stopped with `pause_turn` stays in `messages`, in sequence.